**Block other accounts after a member signs in** is an Enterprise Admin Console switch that keeps personal accounts and other organizations' accounts out of Claude Desktop with no device management. Once a user has used the app signed in to your organization, other accounts are blocked for that computer login from the app's next start, including on personal devices. The switch doesn't enforce sign-in, because the person at the device can remove the block. Enforcement requires deploying `forceLoginOrgUUID` through device management.